Access controls should be set before any connector to a work tool goes live in Claude Cowork, so an admin on Claude Enterprise configures connectors only after role-based access controls (RBAC) exist. RBAC in turn comes after single sign-on (SSO) has been set up. The resulting sequence is SSO, then RBAC, then connectors. Two actions wait until both SSO and RBAC are completely configured: enforcing SSO for the organization and moving users onto custom roles.